`previous_message_not_found` is what cache diagnostics on the Claude API reports when `previous_message_id` names a request that has no stored fingerprint. On September 9, 2026, the API began storing a fingerprint only for requests that include the `diagnostics` object. A request with just the `cache-diagnosis-2026-04-07` beta header was still accepted, but nothing was stored for it. Send `diagnostics` on every turn, starting the first turn like this:

```
"diagnostics": {"previous_message_id": null}
```